**Q: I assumed fetching a prompt from an MCP server would hand me one plain string. What does a Python `get_prompt` method really return, and what do I pass in?**

It returns messages, not a single string. Model Context Protocol (MCP) prompts are sets of user and assistant messages, so a Python client method returns the `messages` attribute of the session's result:

```python
async def get_prompt(self, prompt_name, args: dict[str, str]):
    result = await self.session().get_prompt(prompt_name, args)
    return result.messages
```

You pass two things: the name of the prompt you want, and an arguments dictionary whose keys and values are both strings (`dict[str, str]`). The method forwards both to the session's `get_prompt()`, awaits the result, and gives the caller `result.messages` with the prompt's variables filled in.